**Q: Before I run the Claude Code Receipts plugin, I'd like to know which git commands it executes and what it does with my git email.**

A: Receipts builds its impact report from your session history, and that history mentions directories. To work out which of them are git repos, the plugin runs `git rev-parse` in each one. In the directories that turn out to be repos, it reads the `user.email` setting and runs `git log`. This use of `git` is read-only. Your email has one job: Receipts uses it locally to match commit authorship. The address is never sent.